Code that streams Claude responses through the Anthropic SDK can still receive `stop_reason: "refusal"` while a fallback model is left untried, so it should handle that stop reason itself. This is possible behavior of the refusal-fallback middleware, the opt-in SDK interceptor that resends declined beta Messages requests (`client.beta.messages` in Python) to a fallback model. For streaming calls, the middleware can pass the refusal straight back with no second request.